# Design note: what Claude Desktop applies at launch before its configuration arrives

Administrators who use the Enterprise Admin Console save a configuration, and Claude Desktop fetches it from Anthropic. At each launch the app contacts `api.anthropic.com` to check the user's sign-in and download that configuration. It then checks the same host for changes every 10 minutes by default. The `claude.ai` host is contacted when the user signs in, with sign-in pages loading scripts and browser checks from other required hosts.

There is an interval between launch and the finished download. From version 2.7032.0, each device keeps a copy of part of the most recently downloaded configuration and applies it during that interval at the next launch.

## In the copy

* The organization's ID and name
* The **Block essential telemetry** and **Block nonessential telemetry** switches
* The **Microsoft 365 native sign-in broker** and **Default Quick Entry shortcut** settings
* Some restrictions, such as **Block nonessential services** turned on or **Allow local MCP servers** turned off
* **Block auto-updates** turned on, from Claude Desktop 7.37095.0

## Possibly in the copy

* **Skip WebFetch domain check** turned on
* The **Disabled built-in tools** list

## Left out of the copy

* Other lists, such as the folders and the network hosts that the app may use
* Whether the Claude and Code tabs are available

The copy is partial, so it shouldn't be read as a full record of what administrators configured. It also lasts only as long as the sign-in: when the user signs out of Claude Desktop, the copy is deleted.